A two-person investment research shop spends days building valuation spreadsheets, and the senior partner checks each one against the same mental list. Her partner wonders whether an agent could build the file and be graded against that list.

That is the "Document-producing analyst" archetype in the examples bank of launch-your-agent, Anthropic's Claude Code skill for building on Claude Managed Agents. It covers a research or finance task whose deliverable is a graded artifact, for example a DCF (discounted cash flow) model in .xlsx judged against a rubric. The archetype comes from the DCF example that runs through the Managed Agents Outcomes docs, on rubric-graded deliverables, and the Skills docs, which use the `xlsx` skill.

For later versions, the bank suggests file-based rubrics, pptx/docx variants of the deliverable, and a recurring refresh on a deployment.